**Litmus MCP: Connecting Claude to Litmus Edge Devices**

Litmus MCP is a plugin listed on the Claude marketplace at claude.com/marketplace/plugins/litmus-mcp. Its listing describes its purpose in one line: "Connect Claude to Litmus Edge industrial devices through your Litmus MCP Server." The server in that sentence belongs to the user, and it is the component through which Claude reaches the devices.

The connection has three parts. Claude Desktop sits at one end, and the user's Litmus Edge deployment, with its industrial devices, sits at the other. Between them is the Litmus MCP Server, which the user runs on their own network. The Litmus MCP extension bridges Claude Desktop to that server. For the server itself, the listing refers readers to the GitHub repository at https://github.com/litmusautomation/litmus-mcp-server.

According to the marketplace listing, this arrangement gives Claude access to the Litmus Edge deployment for five kinds of work:

1. Browsing DeviceHub devices and tags.
2. Reading process data, both real-time and historical.
3. Managing Digital Twins.
4. Inspecting system health.
5. Reaching the full Litmus SDK surface.

The listing's verbs differ from item to item. Devices and tags are browsed, process data is read, and system health is inspected, while Digital Twins are managed. The fifth item is stated more broadly than the other four, since it names the whole Litmus SDK surface instead of one kind of object or data.